**Q: A plugin in my Claude Enterprise inventory shows `"owner": { "type": "organization" }`. What am I allowed to do with it over the API?**

That value means the plugin lives in a marketplace (a container of plugins) that your organization owns, and you can manage it through the Plugins API. One exception applies: if its marketplace is synchronized from a Git repository, the plugin cannot receive uploads or be deleted through the API.

Who can use an organization-owned plugin is decided by its installation settings, which you can set for the whole organization or for one group. Read them with an Enterprise Admin API key that has `read:plugins`:

```
GET /v1/organizations/plugins/{plugin_id}/installation_settings
```